The Token + Scope Playbook, a troubleshooting file in the partner-built Zoom plugin for Claude, diagnoses Zoom REST API token failures in five steps:

1. Identify the OAuth app type.
2. Verify the rules for the `me` keyword.
3. Confirm that the scopes match the endpoint being called.
4. Check token expiry and refresh.
5. Confirm the account and app that the token belongs to.

The plugin is part of Anthropic's knowledge-work-plugins repository.